`transparency_log_leaf_index` is the field on an Activity Feed event that gives the event's position in the Access Transparency log (beta). Pass its value as `leaf_index` to `GET /v1/compliance/transparency_log/inclusion` in the Compliance API. That endpoint offers no lookup by activity ID. You always hold the index because it arrives on the event, and you check the returned proof against the event bytes you fetched from the feed.